**I gather business-pulse is supposed to give figures rather than verdicts like "revenue is healthy." Is that right?**

Yes. The writing rules of the business-pulse skill, from Anthropic's small-business plugin, say "Numbers lead, words follow." Claude is told never to write "revenue is healthy" and to write something like "USD 43k this month, ▲ 8% MoM" instead, so that the owner can judge. Names and dollar amounts replace adjectives too: "USD 4,200 from Acme, 23 days overdue" is preferred to "some concerning receivables." Filler is ruled out as well. When part of the brief has nothing worth reporting, Claude writes "No material changes" and moves on.